**Q: Joined Claude Code metrics to self-hosted runner metrics on `session_id`. Empty result. Both have the label, so why?**

The label name matches but the values don't. On port 9464, `session_id` on Claude Code metrics holds Claude Code's own `session.id`, which matches no runner series, so that join returns nothing. Join on `ccr_session_id` instead. The runner's `claude_code_self_hosted_runner_session_idle_seconds` metric lacks that label, so add it:

```text
label_replace(
  claude_code_self_hosted_runner_session_idle_seconds > 600,
  "ccr_session_id", "cse_$1", "session_id", "session_(.*)"
)
```

If your Claude Code metrics have no `ccr_session_id` label, check that `OTEL_METRICS_INCLUDE_SESSION_ID` isn't set to `false`. Self-hosted environments, where runners execute cloud sessions on your own hosts, are in public beta on Team and Enterprise plans.